When one prior-art reference discloses some elements of a patent claim and other references are needed to cover the rest, the case is one of §103 obviousness and not §102 anticipation. Anticipation is reserved for a single reference that contains all of the elements. That dividing line is stated among the invalidity thresholds of `/claim-chart`, the skill in the litigation-legal plugin of Anthropic's claude-for-legal repository that builds and reviews patent claim charts.